**Control flow of `resized_size` (Python)**

`resized_size` is Anthropic's reference function returning the `(width, height)` Claude resizes an image to, before padding. An image that passes `fits` is returned as is. When `height > width`, the function calls itself with the dimensions swapped. Otherwise it binary-searches the long edge from `lo, hi = 1, width`. The `fits` check holds each side, rounded up to a multiple of 28, to `max_edge`, and `count_image_tokens` to `max_tokens`. Defaults suit the standard tier.

```python
import math

def count_image_tokens(width: int, height: int) -> int:
    return math.ceil(width / 28) * math.ceil(height / 28)

def resized_size(
    width: int,
    height: int,
    max_edge: int = 1568,
    max_tokens: int = 1568,
) -> tuple[int, int]:
    def fits(w: int, h: int) -> bool:
        return (
            math.ceil(w / 28) * 28 <= max_edge
            and math.ceil(h / 28) * 28 <= max_edge
            and count_image_tokens(w, h) <= max_tokens
        )

    if fits(width, height):
        return (width, height)
    if height > width:
        resized_h, resized_w = resized_size(height, width, max_edge, max_tokens)
        return (resized_w, resized_h)

    aspect_ratio = width / height
    lo, hi = 1, width  # lo always fits; hi never fits
    while lo + 1 < hi:
        mid = (lo + hi) // 2
        if fits(mid, max(round(mid / aspect_ratio), 1)):
            lo = mid
        else:
            hi = mid
    return (lo, max(round(lo / aspect_ratio), 1))
```